# Updating OpenShell under the openshell-policy quickstart: a checklist

The `managed-agents/self-hosted-sandboxes/openshell-policy` reference in Anthropic's claude-quickstarts repository runs the tools of Claude Managed Agents sessions in NVIDIA OpenShell sandboxes. It proves each sandbox's network policy against a ceiling, a signed file stating the most access a kind of agent may hold. Its ARCHITECTURE.md records three open points that matter when OpenShell moves past 0.1.2.

**1. Re-read `convert.py` after updating `third_party/openshell/proto`.** The module handles every field of 0.1.2's endpoint message by name. If a newer gateway sends a field that the vendored proto does not define, the module refuses the message. Regenerating the client changes the outcome: a field that arrives that way is still dropped before the proof.

**2. Check that prover and enforcer still agree.** The prover reasons over policies, the enforcer applies them, and the design depends on both reading a policy alike. One disagreement was found by hand. Two checks exist: `test_real_prover.py` pins what the prover answers, and this command samples the enforcer:

```
make enforce-check
```

The document proposes something stronger: a table of rule shapes run through both, with the enforcer's Rego evaluated at the pinned version, the way OpenShell's own `runtime_parity` test does it. That would make agreement a gate for every upgrade.

**3. See whether OCSF export has arrived.** On 0.1.2's Docker driver, the supervisor container has a read-only root and cannot create its OCSF log file, so the audit collector reads the gateway's stream. The document says that once OpenShell writes OCSF JSON somewhere the supervisor can write, or exports it, that output should be preferred to parsing shorthand.